**When one of my agents spawns child agents over MCP, tracking who is acting for whom is simply an authentication question, right?**

It sits next to authentication, but the Model Context Protocol (MCP) Enterprise Interest Group treats it as a topic with a distinct focus, called identity propagation and session context. That scope defines how verified identity is surfaced and conveyed across MCP clients, servers and downstream services so that it can be used for policy enforcement and audit. Your case is included: spawned-agent and delegated-agent use cases are part of it, covering identity lineage, least-privilege for child agents, descendant revocation, and auditability across multi-agent chains. The group's output takes the form of problem statements, use cases and recommendations, not SEPs (specification change proposals).